**Before I start packet captures: does the MCP tunnel client have a self-test?**

*The tunnel client of our Claude Enterprise MCP tunnel has never connected. I'd rather not guess.*

It has one. The client ships with `/tunnel-client doctor`, which you run inside the running `tunnel-client` container. It tests DNS, TCP, TLS and the `local proxy`, and your job is to fix whichever check fails.

A full pass leaves two causes open, since `doctor` succeeds in both: the tunnel may be at capacity, or the tunnel client's log may contain `exceeds limit 100`. Check for each of them when nothing fails.

On a research preview tunnel, this procedure applies only on release 3.0.0 or later.